Six skills and one separately grouped component make up the listed contents of a Claude marketplace plugin for earnings work. Spreadsheet auditing belongs to audit-xls, update reports to earnings-analysis, pre-earnings work to earnings-preview, model revisions to model-update, morning meeting notes to morning-note, and writing .xlsx files to xlsx-author. Set apart from those six is the component earnings-reviewer. The plugin that bundles all seven items is Earnings Reviewer.